**Operational security tasks for an MCP tunnel owner**

The shared responsibility model for MCP tunnels on Claude Platform (research preview) puts four operational tasks, among others, on the organization that runs the tunnel:

- Manage the server certificate and renew it before it expires.
- Configure OAuth on each Model Context Protocol (MCP) server.
- Restrict network access for the proxy and for the MCP servers.
- Notify Anthropic if a breach is suspected.

The proxy is Anthropic's routing component, deployed inside the organization's own network.